**Where the cost of a 300-document review shows up**

Suppose an agent in Claude Managed Agents (beta) reviews 300 documents by spreading them over many other agents. The bill has no line for that orchestration itself. Each agent's tokens are charged like any other tokens in the session, priced by the model it ran on, and every model request draws on the session's budget. The mechanism doing the work is a workflow run, one execution of a program the agent wrote, and it has no price of its own.